Dmitri's identity provider (IdP) puts roles in a list of objects, one entry per application, and he needs the Claude apps gateway to treat just one entry's role names as groups. He was about to ask the identity team to reshape the token.

The `groups_jsonpath` field in the `oidc` block of `gateway.yaml` reads groups from such a list and is used in place of `groups_claim`. This example takes the role names from the entry whose `resource_id` is `<id>`; he substitutes his IdP's field names and ID:

```yaml
oidc:
  groups_jsonpath: $.user_authorization[?@.resource_id=='<id>'].permissions[*].name
```

The key requires v2.1.331 or later on each gateway replica. An older gateway fails to boot when the key is present, so Dmitri upgrades all of his replicas before he ships the changed file.